**Design note: a standing Claude setup for reducing support volume**

*Goal.* Find product changes that cut support volume, and be able to repeat the exercise as customer data changes.

*Decision 1: Let Claude segment the customers.* Reviewing interviews, surveys, support tickets and sales call notes one file at a time misses trends that span many records. Claude analyzes all the research simultaneously and detects behavioral trends across hundreds of data points. The resulting personas (profiles of customer types) describe how people really use the product, so the segments come from data and not from the team's assumptions.

*Decision 2: Use connectors for data that keeps changing.* A file upload captures the data at a single moment and goes out of date. Connectors let Claude pull data directly from the tool that stores it, such as Zendesk for support tickets, Intercom for feedback or Google Drive for customer interviews. With these in place, the personas reflect current information and nobody has to export and upload files manually on each run.

*Decision 3: Keep the work in a Project.* Projects in Claude behave as persistent workspaces instead of isolated chats. Project Knowledge and Memory carry uploaded files, earlier work and ongoing decisions across all conversations within that Project.

*Decision 4: Follow the persona analysis with a quick-wins request.* After the personas exist, the team asks Claude to take the largest segment, pull its most common support ticket themes and show which product changes would eliminate the top three issues. The answer identifies changes that lower support volume and improve the experience of the biggest customer group.